# When an LLM gateway demands a client certificate

Some LLM gateways require the connecting client to present a certificate. If Claude Code has none, sessions in Claude Desktop on third-party (3P) can fail even though **Test connection** succeeded. The remedy is to give the device a client certificate. Look for one of two error texts to recognize this case: `No required SSL certificate was sent` or `Unable to connect to API (EPROTO)`.